Sticking to defined parameters, rather than ignoring instructions or making problematic assumptions as other AI models might, is how Anthropic's ASAPP case study characterizes Claude, without specifying a model version. The study treats this alignment as a crucial differentiator for the contact center AI company. Its quoted witness is ASAPP's Director of Machine Learning Engineering, Gabe Maggiotti, who reported that in ASAPP's experience Anthropic's alignment was better.